A team runs a computer use agent that fills in supplier onboarding forms. Their fast model checks in with a pricier model for guidance, and they want no more than three check-ins per turn. With the advisor tool in the Claude Messages API (beta header `advisor-tool-2026-03-01`), where an executor model consults a stronger advisor model, the optional integer `max_uses` sets that ceiling. Left out, the number of calls is unlimited.

```json
{"type": "advisor_20260301", "name": "advisor", "model": "claude-opus-5-6", "max_uses": 3}
```

A fourth call in the same turn gets no advice. Its result is an `advisor_tool_result_error` with `error_code: "max_uses_exceeded"`, and so is the result of any later call in that turn. The request doesn't fail, and the executor carries on with the forms unadvised. This option belongs to the Messages API; Managed Agents has no `max_uses` for its advisor.